**I want my agent to see only its project folder. If I block reads on all of `/Users` in Anthropic Sandbox Runtime, I assume I can re-allow the project, and that system folders like `/usr` stay readable. Is that right?**

Both assumptions are right. The workspace-only recipe for Anthropic Sandbox Runtime (`srt`) denies reading anything under `/Users`, then re-allows the current working directory through `allowRead` and makes it writable through `allowWrite`. On Linux, put `/home` in `denyRead` in place of `/Users`. System paths such as `/usr` and `/lib` remain readable.

```json
{
  "network": {
    "allowedDomains": [],
    "deniedDomains": []
  },
  "filesystem": {
    "denyRead": ["/Users"],
    "allowRead": ["."],
    "allowWrite": ["."],
    "denyWrite": []
  }
}
```